A member of a Claude Team or Enterprise plan has no option to send audio from voice mode or dictation to Anthropic, and the same is true in an organization with zero data retention (ZDR). People on a Free, Pro, Max, or Ultra plan do have that choice, currently in the Claude apps for iOS and Android. The plan-limited feature in question is voice recording sharing, which helps Anthropic improve voice mode and dictation.